An approval gate in Claude Code can be defeated if the engineer it governs is able to rewrite its script. That happens when a hook in managed settings refers to a file beneath `${CLAUDE_PROJECT_DIR}`, since the variable points at the engineer's checkout and one edit there could approve all calls. The script therefore belongs in a directory writable only by an administrator, and the hook's `command` value should give its absolute path, for example `/opt/example-corp/claude-hooks/release-gate.sh`.